# Reasoning on Claude Fable 5.2 and Claude Mythos 5.2: who controls it and where it travels

Both Claude Fable 5.2 and Claude Mythos 5.2 use adaptive thinking on every request, as Claude Fable 5.1 does. Adaptive means that the model itself determines when to think and how much. A developer cannot switch it off or hand it a token budget: `thinking: {type: "disabled"}` is rejected with a 400 error, and so is the manual form, `thinking: {type: "enabled", budget_tokens: N}`.

The control that remains is the effort parameter, which sets how deeply the model thinks. All five effort levels work on both models. A request that sets none runs at `high`, the same default as Claude Fable 5.1.

Reasoning is carried through a conversation in thinking blocks that the application sends back, and two boundaries limit where it survives.

The first boundary is the model. Certain switches discard the conversation's reasoning and raise no error; returning from Claude Fable 5.2 to Claude Fable 5.1 is one such switch. Confirm that a given switch keeps the reasoning before moving a conversation to or from either 5.2 model.

The second boundary is the account. A thinking block from either model works in the account that produced it or in an account linked to that one. If any other account submits the block, the API removes it before the model receives it, and the request completes successfully. This removal can be made visible on the Claude API and on Claude Models on Google Cloud (Google managed): with the beta header `thinking-binding-controls-2026-08-01`, the response's `input_transformations` lists every dropped block with `reason: "organization_binding_mismatch"`.